`amount` on a row from `GET /v1/organizations/spend_limits/effective` is the cap that applies to a Claude Enterprise member, and two of its values carry special meaning. A `null` amount means the member is unlimited. The string `"0"` means included usage only. Code that uses the Spend Limits API to find members close to their cap should count anyone with a `"0"` cap as already at the limit, and should compute a spend-to-cap ratio only for positive caps.